**Can I parse the error body in a credential validation result?**

*When the beta `mcp_oauth_validate` call on the Claude API captures an HTTP error for a vault credential, I'd like to parse it and show my team what went wrong. Is it the raw response exactly as the server sent it?*

It may differ from the original. The captured object, `BetaManagedAgentsRefreshHTTPResponse`, has four fields: `status_code` (the HTTP status code), `content_type` (the value of the `Content-Type` response header), `body` and `body_truncated`. The `body` has sensitive values scrubbed and may be cut short, and the boolean `body_truncated` tells you whether that happened. Check that flag before assuming the text is complete. The same object type appears under `mcp_probe.http_response` for the MCP server and `refresh.http_response` for the token endpoint.